A single trailing "s" separates two names that sit a few lines apart in a Ruby program calling Claude. When choosing the model for the request, leave the "s" off. When checking whether a content block of the response is text, keep it. In the Anthropic Ruby SDK the first case is written `Anthropic::Model::CLAUDE_OPUS_5_6` (the constant for `claude-opus-5-6`), and the second is `Anthropic::Models::TextBlock`, passed to `is_a?` in the `message.content.each` loop.

```ruby
model = Anthropic::Model::CLAUDE_OPUS_5_6   # singular

message.content.each do |block|
  puts block.text if block.is_a?(Anthropic::Models::TextBlock)   # plural
end
```